**Ballpark: how long does a small Claude Code dynamic workflow take, and what does it cost?**

One data point is the sample run in the Claude Cookbook, published July 22, 2026. It was launched from the Python Agent SDK and fact-checked 10 claims in a draft investor update against four source files. Claude wrote a 79-line JavaScript orchestration script with extract, verify, skeptic and report stages. The last progress line showed 50 agent tool calls and 198,723 tokens at 52 seconds. The run finished in 1.3 minutes and cost $0.60.

Those figures describe a single run. Workflows use substantially more tokens than one agent because they spawn many subagents. If a stage fails and the workflow is relaunched, completed agents return cached results, but the cost still rises for the redone stage.